An admin who needs to control access to Claude in Slack, or cap how much it can spend, does both in claude.ai admin settings. The cost of the work itself is charged to the organization's usage balance. Together, those access controls, spend limits and billing arrangements make up the governance and billing side of Claude Tag, Anthropic's hosted Slack app.